After a call or a meeting, a user may want to log notes, keep track of engagement history, and set a follow-up task that has a deadline. All three jobs can be done from Claude through the integration for Attio, a customer relationship management (CRM) product. The Claude marketplace listing for Attio names each of them among the integration's capabilities.